**Finding a file after a desktop cleanup**

A budget spreadsheet that used to sit on the desktop can be hard to spot once everything has been sorted into new folders. Hunting through each folder isn't necessary if Claude did the sorting. Keep going in the conversation for the file-organizing task you ran in Claude Desktop and ask where the spreadsheet ended up. Claude can answer because it remembers which items it moved during that task and the location each one went to.